**We manage our Macs with Kandji. How do I push Claude Desktop out through it?**

Kandji is one of the mobile device management (MDM) solutions you can use to deploy Claude Desktop for macOS, alongside Jamf and Microsoft Intune. The procedure has two steps:

1. Upload the Claude Desktop PKG, the standard macOS installer package, to your MDM solution.
2. Deploy it to the target machines.

This kind of automatic deployment is for administrators on Team or Enterprise plans. After installation, Claude Desktop updates automatically when new versions are released, unless you disable auto-updates via enterprise policies.